**Deleting a skill version from the command line with a Claude API key**

With a Claude API key in `$ANTHROPIC_API_KEY`, a skill's ID in `$SKILL_ID` and the version's identifier in `$VERSION`, a single curl command removes that version of the skill:

```bash
curl https://api.anthropic.com/v1/skills/$SKILL_ID/versions/$VERSION -X DELETE -H 'anthropic-version: 2026-10-21' -H "Authorization: Bearer $ANTHROPIC_API_KEY"
```

`$VERSION` is the version ID, or a Unix epoch timestamp if the request carries the `skills-2025-10-02` beta header. The endpoint that this command reaches is the Claude API's Delete Skill Version.